To learn which cap on usage credits stopped a Claude Code request, read the wording of the error. Possible openings include:

```text
You've hit your monthly spend limit
You've hit your individual spend limit
You've hit your org's monthly spend limit
You've hit your team's shared budget
You've hit your channel's monthly spend limit
```

In an organization with usage-based billing, the words `spend limit` become `usage limit`, which gives text like `You've hit your individual usage limit`. All of these are variants of the Claude Code spend limit message.